**I stored a placeholder keyed on just the control in our Compliance API Security posture job. What does it do while open, and what closes it?**

Placeholders for decision-table rows 9, 11, and 15 of the daily check use the control alone as their key. While one is unresolved, you flag nothing more for that control.

Any one of three events resolves it:

- A newer activity arrives.
- The attestation shows in the endpoint's response.
- Two consecutive runs fit a different row of the decision table.

One resolution carries a flag of its own. A row 9 placeholder (stored `accepted_risk`, no attestation shown, and `status` `passed`, `matches_profile`, or `exceeds_baseline`) that resolves because the attestation shows as `failed_check_accepted_risk` gets flagged for review once.